Omitting a tool from `allowed_tools` does not make it disappear in the Claude Agent SDK for Python. That list only decides which tools run freely: unlisted tools can still be used after approval, and read-only ones like `Read` are permitted by default anyway. A developer who wants a tool gone from Claude's context altogether has to add it to a separate list, `disallowed_tools`.